**The `usage` object on `session.usage` (Claude Managed Agents, beta)**

`usage` (`BetaManagedAgentsSessionUsageSnapshot`) is the part of a Claude Managed Agents `session.usage` event that holds the session's cumulative totals at snapshot time. Every field in it is optional:

- `input_tokens` and `output_tokens` count tokens across all turns.
- `cache_read_input_tokens` counts tokens read from the prompt cache.
- `cache_creation` counts tokens used to create prompt cache entries, broken down by cache TTL.
- `server_tool_use` reports server-executed tool usage.
- `list_cost` gives the cost at public list rates.
- `active_seconds` gives the time during which at least one thread was running.